Include `permission_policy` for each custom tool when updating an agent or a session in Claude Managed Agents (beta). The field, named `permissionPolicy` in Java and PHP and `PermissionPolicy` in C# and Go, carries the tool's permission policy. A custom tool sent without it has its policy go back to `always_allow`. Code that reads the tools and sends them back is covered by the same warning, and should check that the outgoing request still has the field.